**Message ordering question: a user interrupts while Claude's `wait` call is unanswered and one async job continues. How is the next message laid out?**

Stop holding the wait. With async tools on the Claude API (supported models only), send one `user` message with the wait call's `tool_result` and any late results (later outputs of async calls), then the user's text at the very end.

Because a call stays running, Anthropic recommends appending a space and this text to the wait answer's `content`:

```text
If a message from the user follows that you have not answered and it needs a tool call, make that call now. Otherwise write your reply in a response with no call, even if you can only say that the work is still running. Do not call wait in that response.
```